**Q: If my custom slash commands are in a gitignored folder, Claude Code won't discover them, right? Also, is there a budget flag for SDK runs?**

The first part stopped being true in Claude Code 2.0.28. With that release, discovery of custom slash commands, subagents and output styles no longer respects .gitignore, so a .gitignore entry is not what keeps any of those three kinds of customization from being found.

The budget flag comes from the same version. Claude Code 2.0.28 added this flag to the SDK:

```
--max-budget-usd
```

Anthropic's changelog lists both changes alongside the new Plan subagent for plan mode.